**After I stop clients to replace the sample server API key on self-hosted Claude Managed Agents, how long do I wait?**

Stop your clients and any workers of your own, then wait 1 minute longer than the sandbox idle time. The pause lets sandboxes save their memory store files. The setting and the default depend on your deployment:

| Deployment | Setting | Default wait |
| --- | --- | --- |
| Kubernetes | `sandbox.idleTimeout` | 6 minutes (31 on 0.15.0 or earlier) |
| Docker Compose | `CMA_SANDBOX_MAX_IDLE` in the running release's `.env` | 2 minutes |

Those defaults already include the extra minute. Replacing the sample key is required when upgrading from 0.17.0 or earlier.